**Claude's advanced reasoning in fair, explainable moderation**

Advanced reasoning lets Claude interpret complex moderation guidelines and apply them uniformly. That consistency helps ensure fair treatment of all content and reduces the risk of inconsistent or biased decisions, which can undermine user trust. Claude can also generate detailed, coherent justifications for users or regulators who want the reasons behind a decision, and this transparency supports trust and accountability.